After hearing a story about a cleanup command that wiped someone's user folder, a game developer on Windows wondered whether Claude Code would stop the same mistake on his PC. His projects mix Git Bash commands, shell scripts and PowerShell.

Claude Code has a guard that covers part of this. Version 2.1.348 (December 15, 2026) added a Windows check that refuses an `rm` of the user's home folder when it is typed directly in a Git Bash command.

The check has three gaps. It does not catch such an `rm` inside a script, inside `bash -c`, or in PowerShell. A direct Git Bash deletion of his home folder is refused, but a cleanup script that does the same thing is not covered, so he should still read scripts, `bash -c` commands and PowerShell deletions before letting them run.